Compare two requests for guidance in one long Claude Managed Agents (beta) session: a planning question near the start and a final review near the end. The review consumes more input tokens, because the consulted model gets everything the primary thread has in its conversation up to that point. A developer has no cache option to adjust in response, as prompt caching for that model is automatic with nothing to configure. The feature is the advisor, enabled through `advisor` in the `multiagent` block and unavailable on Amazon Bedrock.